A records manager keeps an inventory of how long each office system holds its content. Lawyers have begun chatting with Claude and running desktop sessions, and he wants to know whether the firm can choose that period and how short it can be.

Anthropic's Claude for legal adoption roadmap addresses this in its CIO FAQ. Enterprise plans support custom data retention for both Claude.ai conversations and Claude Cowork sessions. The lower bound appears in the FAQ's answer on Zero Data Retention (ZDR), which says that custom retention windows for those surfaces are "configurable down to 30 days." That same answer says ZDR does not apply to Claude.ai and Cowork, because they need server-side storage to function. His inventory entry reads: Enterprise plan, custom window, configurable down to 30 days.